**Q: Before setting up Claude Code I sent a test request to our LLM gateway's `/v1/messages`, and it complained that the model is unknown. So my key is bad?**

Your key is fine. An error naming an unknown model shows that both the URL and the credential work, because the gateway had to authenticate the request before it could reject the model name. Two results of that direct one-token test confirm your values. One is a response with a `content` field, which means the gateway is reachable and accepts the credential. The other is the unknown-model error that you got. A rejected credential looks different: the gateway returns `401`.